An agency opens a new Claude API workspace for each client project, and its administrator, Ren, keeps a checklist item to enable the shared build pipeline's access in each one.

Setting `applies_to_all_workspaces` to true on the pipeline's federation rule, which binds its OIDC identity to a service account, replaces that step. The rule is then enabled for every workspace in the organization, including ones created later:

```json
{"applies_to_all_workspaces": true}
```

With the flag on, `workspace_ids` is ignored at exchange time, even if the list is non-empty. The target service account must still be a member of the workspace chosen at exchange; it is implicitly a member of the default workspace.

If Ren prefers an explicit list, `workspace_id` is required at creation, and further workspaces are added through the `/federation_rules/{federation_rule_id}/workspaces` sub-resource.